**I'm new to the Zoom Apps SDK. Once it's configured, how do I switch the meeting into my custom layout and find out who's there?**

Call `runRenderingContext` with the view set to `'immersive'`, then fetch the attendees with `getMeetingParticipants`. Immersive mode is the view in which an app's Layers API layout replaces the standard Zoom gallery view. The quick start in the Immersive Experiences guide of the Zoom plugin, a partner-built Claude plugin in Anthropic's knowledge-work-plugins repository, shows these steps after `zoomSdk.config()`:

```javascript
// Start immersive mode
await zoomSdk.runRenderingContext({ view: 'immersive' });

// Get participants and layout them
const { participants } = await zoomSdk.getMeetingParticipants();
// ... position participants with drawParticipant()
```

The app then places each person from `participants` on screen with drawParticipant().